**The job of `ant apply`: plan, sync, record**

`ant apply` is a command of Anthropic's `ant` CLI that takes resource files from a repository and syncs them to the Claude API. A run does three things. It prints a plan, it creates or updates only the resources that differ, and it writes the ID of each resource into `claude-lock.json`, which should be committed. Anthropic recommends this flow for defining Managed Agents resources. It needs `ant` 2.18.0 or later, since earlier versions can refuse to apply some agents and deployments.

```sh
ant apply agents/summarizer.md environments/cloud.yaml
```